Start, delta and stop appear twice among the ways C# code can inspect a Claude API streaming event: once in plain form and once for content blocks. The plain trio is `TryPickStart`, `TryPickDelta` and `TryPickStop`, named without a `Message` or `Raw` prefix. The content block trio is `TryPickContentBlockStart`, `TryPickContentBlockDelta` and `TryPickContentBlockStop`. All six methods belong to the C# SDK's `RawMessageStreamEvent` type.

```csharp
if (streamEvent.TryPickContentBlockDelta(out var delta))
{
    // streamEvent is a content block delta
}
```